**Debit first, then credit**

In a board-game café's loyalty app, Claude can call one tool that removes points from a card and another that adds them to a friend's card. The developer's loop expects a single call per response, and it stumbles when a response contains both.

This is Parallel Tool Use in the Claude API: several tool calls in one response. It has its own execution semantics, which the loop has to respect, and the developer has two routes.

One is to support it. That means handling every call in the response and following the result-formatting rules, because those rules are what keep parallel calls working. The other is to turn it off, since Parallel Tool Use can be disabled, which is worth considering where order matters as it does for point transfers. The Parallel Tool Use documentation on platform.claude.com explains the semantics, the formatting rules and how to disable it.